**Q: From an engineering standpoint, was SuperLawyer hard-wired to Claude from the start?**

It was not. Law&Company designed SuperLawyer, its South Korean AI legal assistant, on a flexible architecture able to accommodate various AI models. The design also made it easy to update system prompts (the standing instructions given to the model) and to experiment with different data implementations. Anthropic's case study notes that building this initial architecture took significant effort, but that implementing Claude inside it proved straightforward. At the time of the case study, the team was continuing to fine-tune Claude's system prompts to optimize performance according to its own standards.